# FAQ: features that seem to be missing from a Claude Code session

**Where did Claude-drafted feedback go?**
It was removed on December 7, 2026. The SendFeedback tool, the draft cards, and the `/feedback` queue were removed with it.

**How do I send feedback now?**
Run `/feedback` at the Claude Code prompt and write the report yourself.

**Are my unsent drafts lost?**
They remain in `~/.claude/feedback/drafts/` as JSON files, but not indefinitely. Claude Code's automatic cleanup can delete a draft once 30 days have passed since it was last saved. If your `cleanupPeriodDays` setting is shorter than that, deletion can come sooner.

**Why does Claude no longer add items to the task list?**
The task list depends on the task-tracking tools, such as `TaskCreate`, and these aren't always provided. You get them by default with Opus 4.7, Sonnet 4.6, Haiku 4.5, or an earlier model. You also get them on any model in a background session or a cloud session. Everywhere else they stay off until you opt in, and Claude puts nothing on the list in the meantime.

**Why are they off on later models?**
There are two reasons. On models later than Opus 4.7, Sonnet 4.6, and Haiku 4.5, Claude follows multi-step work without needing a written checklist, and the definitions and reminders that come with the tools use up context.

**My team serves a model under a custom name through an LLM gateway. Does that matter?**
Yes. A model ID that Claude Code doesn't recognize counts among the cases where the task-tracking tools are off until you opt in.